Tracking when a Zoom meeting begins and finishes takes two Zoom WebSocket events. Both samples in the Zoom plugin's WebSockets event reference include `id`, `uuid`, `host_id`, `topic` and `start_time` in `payload.object`. The sample for a meeting's beginning adds `type` and `timezone`, and that event is `meeting.started`. The sample for its end adds `end_time` and `duration` instead, and that event is `meeting.ended`. The first of the two appears below.

```json
{
  "event": "meeting.started",
  "payload": {
    "account_id": "abcD3ojkdbjfg",
    "object": {
      "id": 1234567890,
      "uuid": "abcdefgh-1234-5678-abcd-1234567890ab",
      "host_id": "xyz789",
      "topic": "Weekly Team Sync",
      "type": 2,
      "start_time": "2024-01-25T10:00:00Z",
      "timezone": "America/Los_Angeles"
    }
  }
}
```